**"Tap again" on a custom Claude for Android widget**

"Tap again" is what a custom Claude for Android widget usually shows before a delete or similar action in a connected app, and a second tap runs the action. A widget normally changes things in a connected app only after the user taps it. In some cases the Claude app shows the details and asks first, for example before sending an email or a message, or when the widget also uses Claude. Custom home screen widgets are in beta on the Pro, Max, and Ultra plans.